Quillit, the Civicom qualitative research product that uses Claude, can accommodate the combination of all types of research data, whichever platform captured it, according to Anthropic's case study. One client quoted there said: "Once oriented, Quillit is very easy to use. I like the ability to segment responses in an easy way and with a single file. I like that it will accommodate multiple file types."